**Q: I inherited an MCP server where every list result is wrapped, like `{ "forecasts": [ ... ] }`. Why didn't the author just return the array?**

The likely explanation is the older protocol rule. Before SEP-2106, a Model Context Protocol (MCP) proposal created on 2026-01-06, the `structuredContent` field that carries a tool's JSON result was defined as:

```typescript
{ [key: string]: unknown }
```

That type is an object with string keys, so a top-level array was impossible. Developers had to put their arrays inside a container object, and a key such as `forecasts` served that purpose. SEP-2106, which is Final, changed the field to accept any JSON value validated by the tool's `outputSchema`. Check the current MCP specification and changelog for the authoritative rule before restructuring results.